"Can Claude start an answer and then quit?" asks a new engineer at a concert ticketing startup, who wants to know which features need protecting.

It can. Safety classifiers check a Claude response while it streams and can stop it for a possible policy violation. Claude Platform calls this a streaming refusal, and it may come after part of the text has been delivered. Four kinds of behavior are exposed, and the startup has all of them:

* The fan chat shows text as it arrives.
* The seat-swap feature acts on partial output, a tool call, before the response ends.
* The same chat keeps the conversation going after a stream stopped early.
* The venue research job follows the events of a Claude Managed Agents session (beta on the Claude API and Claude Platform on AWS).

Each stream handler needs to detect the refusal and discard the partial text.